**Q: I've built on Zoom before. If I read the names right, the Claude plugin's Meeting SDK command is for embedding Zoom meetings and the Video SDK one is for custom video sessions. Yes? And what about REST?**

Yes, that reading is right. In the Zoom plugin from Anthropic's `anthropics/knowledge-work-plugins` repository, `/build-zoom-meeting-sdk-app` routes into embedded Zoom meeting implementation details, and `/build-zoom-video-sdk-app` routes into custom video-session implementation details.

REST has its own command. `/build-zoom-rest-api-app` routes into Zoom REST endpoints, scopes and resource patterns.

The skill folders have shorter names than the commands. They are `skills/meeting-sdk/SKILL.md`, `skills/video-sdk/SKILL.md` and `skills/rest-api/SKILL.md`.